**Q: If a design misses a hard requirement, the trade-study-report skill just gives it a poor score and lets it sink to the bottom, correct?**

No. The trade-study-report skill in the Claude for Manufacturing plugin checks constraint compliance in Step 5, separately from scoring. An option that violates a hard requirement is "disqualified, not low-scoring." The skill treats these as different things, calls mixing them a common error, and keeps them apart throughout the study. A disqualified option never appears in the ranked comparison, not even in last place. It goes into its own list, with the violated requirement named.